An attacker could register someone else's URL as a webhook callback so that an MCP (Model Context Protocol) server floods the victim with POSTs; signatures do not help, because the victim still receives the traffic. SEP-3415, the Events extension (created 2026-10-05), therefore keeps delivery off until the endpoint has been verified, and rate-limits both subscribes and traffic to each destination. Caching the outcome per `(principal, url)` prevents one principal's check from waiving another's. This required step is called endpoint verification.